**Does Ask Aya run on a single Claude model, and what did NDWA test providers on besides privacy?**

It uses several. Ask Aya, the National Domestic Workers Alliance's (NDWA) support tool, routes queries, evaluations, and monitoring across Claude Opus, Sonnet, and Haiku according to how complex the question is. Anthropic's case study says this keeps the architecture model-agnostic while managing cost. On top of privacy, the NDWA team continuously evaluated each candidate model provider on three things: accuracy, a tone that sounds like NDWA's own organizers, and cultural fluency across English and Spanish.